# Code review: a Connector status check

The script under review calls Get Connector in the Claude API's Connectors API, a beta for Claude Enterprise organizations, and reports on one Connector (a remote MCP server that the organization has added).

```bash
curl https://api.anthropic.com/v1/organizations/connectors/$CONNECTOR_ID \
    -H 'anthropic-version: 2026-10-21' \
    -H 'anthropic-beta: ce-connectors-2026-09-16' \
    -H "Authorization: Bearer $ANTHROPIC_API_KEY"

# Planned handling of the result:
# 1. 404 -> report "connector disabled"
# 2. any "blocked" entry in tool_policies -> report "disabled"
# 3. always print the directory_url from directory_connector
# 4. print updated_by as a plain string
```

**The request: approved.** The URL, version header, beta header and bearer token are all correct.

**Step 1: change.** Removal and disabling are different states. A connector that the organization has removed returns `404`, while the disabled state appears in the returned object as `enabled` set to false. A missing beta header also gives `404`, so the message should not assume a single cause.

**Step 2: change.** The rule is narrower than "any blocked entry". The `enabled` field is false exactly when `tool_policies` includes a `*` entry of `blocked`. Reading `enabled` directly is simpler.

**Step 3: add a guard.** The `directory_connector` field is set exactly when `installation_source` equals `directory`. For a value such as `custom`, there is no directory record to read. Where it is set, the example response shows `id`, `description`, `directory_url`, `name`, `url` and `"type": "directory_connector"`.

**Step 4: change.** In the example response, `updated_by` is an object, as is `created_by`. Both have `"type": "user_actor"` along with `email_address`, `name` and `user_id`, so the script should pick the field it wants to print.